In the example timeline of Anthropic's Code Modernization Playbook, the "Month 3+" phase expands modernization on the basis of proven patterns. Teams take on increasingly complex systems such as core actuarial engines, real-time risk modeling platforms and integrated policy calculation systems. AI agents now work with accumulated knowledge: they reuse proven conversion patterns, identify common anti-patterns before these cause issues, and suggest architectural improvements beyond translation. Teams establish a "modernization factory" approach, consisting of parallel teams on different systems, shared libraries of conversion utilities, automated testing frameworks and continuous knowledge capture.